A long-haul truck driver linked three accounts so Claude could help him sort out a messy few months. Things are now in order, and he'd like Claude to stop seeing one old card. He isn't sure whether the connection can be undone.

It can. In Personal Finance in Claude, which Anthropic announced in beta on November 5, 2026, a user can unlink an account at any time. Once an account is unlinked, Claude can no longer see its data. Claude sees information only for the accounts a user chooses to connect, so he can unlink the old card and keep asking about the other two. How data is used and kept is covered in the Help Center, with more details in Anthropic's Privacy Center.